A code-migration service opens a pull request whenever its agent's turn ends. Last week an engineer halted a migration partway, and the service still opened a pull request full of half-converted files.

The service was reading `stop_reason: end_turn` as proof of completion. In Claude Managed Agents that value covers two cases: the turn finished on its own, or a `user.interrupt` event stopped it. No interruption-specific stop reason exists, so a drain loop (code that reads events until the session goes idle) cannot tell the cases apart from `stop_reason` alone.

The client has to keep that knowledge itself. The service can set a flag for the session when it sends `user.interrupt`, then check the flag when `end_turn` arrives. With the flag set, the turn is treated as cut short and no pull request is opened.